When an Entra ID token leaves a device running Claude for M365 and goes to AWS, it is being traded for short-lived credentials. AWS performs the exchange after the Office add-in passes the token along. The flow behind this traffic is the Bedrock sign-in, used in third-party platform deployments of Claude for M365 where the organization's own Bedrock endpoint handles model requests.